**There are several ID-looking strings in a Claude API workspace object and I keep mixing them up. How can I tell which is which?**

Look at the prefixes. In the example response for Get Workspace (`GET /v1/organizations/workspaces/{workspace_id}`, a beta organization workspaces endpoint of the Claude API), the four identifiers look like this:

```json
{
  "id": "wrkspc_01AbCdEfGhJkLmNpQrStUvWx",
  "compartment_id": "f8a7b6c5-4d3e-4f1a-8b9c-0d1e2f3a4b5c",
  "external_key_id": "ekey_01SDCCSbTxrXDpWc1phhtcfK",
  "user_profile_id": "uprof_01SDCCSbTxrXDpWc1phhtcfK"
}
```

The Workspace's own `id` begins with `wrkspc_`. The value of `external_key_id` begins with `ekey_`, and `user_profile_id` begins with `uprof_`. The odd one out is `compartment_id`, which has no prefix of that kind and is written as a UUID.